Someone on Mei's research team removed an environment last month, and she needs a rough idea of how it was set up so that she can build a similar one. She also has a script that prints the setup of every retired environment, and it fails on some records.

The Compliance API feed at `GET /v1/compliance/activities` explains both. The `environment_deleted` activity includes `config`, a summary of the configuration that the environment had when it was deleted. The `environment_created` activity includes the same kind of `config` summary for the configuration that the environment was created with. Matching the two on `environment_id` lets Mei compare the starting and ending summaries.

The script fails because `environment_archived` has no `config` field. That activity carries the `environment_id` and `actor` without a configuration summary, so her code should skip the lookup for archived environments.